A research pipeline that runs for dozens of turns on the Messages API might allow its executor model eight consultations with the advisor model in total. No parameter of the beta advisor tool enforces a conversation-wide total, so the pipeline keeps its own counter. After the eighth call, it stops including the advisor in `tools`, and it has no need to strip earlier `advisor_tool_result` blocks. One caution concerns histories that hold thinking blocks: there, the request after removal can get a 400 error unless `thinking.block_binding.prefix_mismatch_behavior` is `"drop_block"`.